`running` and `idle` are both states in which a Claude Managed Agents session accepts events. Messages queue and are processed in order, so a client may send the next one without waiting for a response. Two situations are stricter and accept only settle events. One is a session waiting on the client, marked `stop_reason: requires_action`, where a `user.message` returns a 400 unless the session has async tools. The other is a session paused at its budget, marked `budget_reached`, which resumes once the budget is changed or removed.